**Decision guide: reading nulls and absences in the claude-for-manufacturing consolidated dataset**

The consolidated dataset, written by the `data-consolidate` skill of the claude-for-manufacturing plugin, gives missing data specific meanings. This guide covers the cases a reader meets on its work order and quoting tabs.

**The `routings` tab is not there.** No routing source exists, and the report names the tab as missing. The tab is left out on purpose, because an empty one would read as "this part has no operations," which is false.

**`part_revision` is null on a routing.** Treat the routing as revision-unknown. Null does not mean "current," and the routing is never assumed to match the drawing.

**`routing_mismatch` is null.** Neither mismatch applies. The other values are `no_matching_part`, when the part is absent from the item master (mismatch class 1), and `revision_mismatch`, when the routing is for a revision other than the one being quoted or held as current (class 4, with no automatic fix).

**`cell` is null.** The Plant context has no machine class to work center map, and the report says so. The pair `work_center` / `work_center_verbatim` is still required.

**`actual_setup_hours` and `actual_run_hours` are null.** The source lumped setup and run into one figure, and `confidence_reason` states that the split is unknown.

**`sales_order` / `sales_order_verbatim` is null on `production_work_orders`.** The source holds no link to a sales order. These fields arrived in contract version 5, beside part, qty ordered, due date and status.

**Closed-job cost is null.** From version 6, `actual_material_cost`, `actual_labor_cost`, `actual_burden_cost`, `actual_subcontract_cost` (each with `currency`), `qty_completed`, `closed_date` and `revision` are carried where the ERP holds them, and every one is nullable.